# Decision guide: awkward cases when building a report spec

In Anthropic's Small Business plugin, the report-builder skill resolves every report to a report spec, a fixed definition of timing, metrics, data sources and notes. The cases below show what the skill calls for when a request is not straightforward.

**If it is tempting to pull data first.** The spec comes before any data is pulled. It is what gets saved, and it is what makes the report repeatable.

**If no connectors are available.** Build the spec anyway from a file such as an uploaded sales CSV. The skill's reference says this path produces exactly the same shape of spec, and that the report is degraded only where the data itself is missing.

**If the upload lacks a needed column.** The sample product profitability spec shows the approach. It calculates gross margin as (revenue - COGS) / revenue, where COGS is cost of goods sold, and it notes that a COGS column must be present in the sales export. When the column is absent, the report shows revenue and units only and states that margin is unavailable.

**If a request can be read two ways.** Ambiguity belongs in the Notes field and is not to be resolved silently. When the owner clarifies a point, the skill has Claude write down what they said. Six months later, that note is the only record of why the number is calculated as it is.

**If the owner lists many unrelated metrics.** Under the rule "One report, one purpose", eight unrelated metrics are probably two reports. Claude is told to suggest splitting them instead of building a single unreadable pack.